# Questions about plugins and VS Code in Claude Code 2.1.290

The answers describe the release of October 5, 2026. A mod is an extension that registers plugin hooks, which are handlers for Claude Code events.

**Can I run a marketplace's install command without leaving VS Code?**
Yes. The release added a way to review and run a plugin marketplace's install or update command from the Manage plugins dialog in VS Code.

**Why do messages in VS Code now show times?**
Message timestamps were changed to show by default. Turn them off with the setting named Claude Code: Show Message Timestamps.

**How do I find out whether a mod's gating hooks have a `.catch`?**
Run `claude plugin validate`. In 2.1.290 it began to list every hook that the mod registers at a gating site and to say, for each one, whether a `.catch` is present.

**Is that list available to a script?**
It is. Add `--json` and read the `gatingHooks` entry:

```bash
claude plugin validate --json
```

**Can my mod see tool calls that the API ran itself?**
It can, through the result of its `turn.step` hook. The release added `serverToolUses` there, which lists the calls that the API ran on its own side (the advisor). Five pieces of information come with each call: its id, its name, its input, its start and its end.